**Q: What comes back from `POST /v1/messages`? And can I validate the ID with a fixed-length check?**

Creating a message with `POST /v1/messages` in the Claude Messages API returns a `Message` object. Its `type` field is always the string `"message"`. Its `id` field is a string that uniquely identifies the object.

Skip the fixed-length check. The format and length of these IDs may change over time, so a regular expression or a database column sized to the IDs you see today could reject or truncate a valid one later. Treat `id` as a string of variable length and store it whole, without reading meaning into its structure.